**Does a removal session on the EFS review role keep its read and write access while it deletes?**

It doesn't. In the review role of an Enterprise Frontier Safeguards (EFS) customer-held Amazon S3 bucket, source identity `anthropic-efs-review-removal` has just two S3 actions: `s3:ListBucketVersions` and `s3:DeleteObjectVersion`, under `review-cases/*`, `review-summaries/*` and `review-notices/*`. It is also the only identity in the role that can delete.

The S3 read and write statements exclude it like this:

```yaml
StringNotEquals:
  aws:SourceIdentity: anthropic-efs-review-removal
```

The identities `anthropic-efs-review-cases` and `anthropic-efs-review-responses` each hold all the role's other grants. Only two Anthropic roles, `anthropic-review-broker-cases` and `anthropic-review-broker-aws`, may assume the role with the removal identity.